**`CLAUDE_CODE_DISABLE_EXPLORE_PLAN_AGENTS` in Claude Code**

`CLAUDE_CODE_DISABLE_EXPLORE_PLAN_AGENTS` is an environment variable that removes only the built-in `Explore` and `Plan` subagents from Claude Code. Explore searches codebases, and Plan designs implementation plans. With the variable set to `1`, Claude reads and explores files directly instead of delegating to them. It requires Claude Code v2.1.198 or later.

```text
CLAUDE_CODE_DISABLE_EXPLORE_PLAN_AGENTS=1
```